Does the order of two builder calls decide which secret goes out? A Java developer on a library catalog's recommendation feature worries about it. The code supplies a token for Claude, also loads settings from the environment, and runs on hosts where an unrelated key is exported.

In the Java SDK v3, which uses API version `2026-10-21`, the order doesn't matter. Once `apiKey`, `authToken` or `configurationProvider` is set on the builder, it is the only credential. `fromEnv()`, called before or after, takes no credential from the environment or from a profile on disk:

```java
AnthropicClient client = AnthropicOkHttpClient.builder()
    .authToken(authToken)
    .fromEnv()
    .build();
```

This client sends only the token. In v2 the worry was justified, because a key or token that `fromEnv()` found could be sent as well, or instead of the one set in code.